An engineering manager, Olu, hears that the triage agent never sees its own access token and concludes that it cannot change anything in the team's error tracker. That conclusion does not follow. Storing an MCP token in a Claude Managed Agents vault keeps the token out of the sandbox, but the agent can still do anything that the OAuth grant and the enabled tools allow.

The limits come from two other places, and the Sentry triage quickstart in Anthropic's claude-quickstarts repository keeps both read-only. The grant is what the user approves on Sentry's consent screen, which is only **Inspect Issues & Events** and **Seer**, Sentry's root-cause analysis feature. The agent's `mcp_toolset`, its list of permitted MCP tools, is fail-closed with four tools enabled, so tools that Sentry adds later do not appear. Olu should review those two settings.